Crew coordinators at a film production company share homemade folders that teach Claude to format call sheets. The company uses Claude Enterprise, and its IT lead would like uploads checked automatically for anything malicious, but cannot find where to switch that on.

Those folders are custom Agent Skills, and Claude Enterprise organizations can turn on automated security scanning for them. The setting is called **Plugin security scanning**. In claude.ai, it is under **Organization settings**, on the **Policy settings** page:

https://claude.ai/admin-settings/plugins/policy

Scanning covers Skills in claude.ai and Claude Cowork, and it applies to those that members upload or edit after the setting is on. It doesn't extend to the Claude API, so if the company later uploads Skills through `/v1/skills` for a scheduling app, those go unscanned. The IT lead should keep manual review in place too, since scanning doesn't replace it.